**Q: Can I jump straight to Step 2 of the clinical-trial-protocol skill? And what happens if I say no to it?**

Skipping ahead fails when the earlier waypoint files, the saved outputs of previous steps, are missing. Step 2 (Protocol Foundation) of this anthropics/healthcare skill then shows:

```
Error: Required waypoint files not found.
Cannot draft protocol without previous phase data.
Please run steps in order (Step 0, Step 1, then Step 2).
```

Declining is handled differently. If you turn down the protocol foundation, the skill reports that it was skipped at your request and that Step 2 is not completed. No waypoint files are created in that case, and you can return to the step later.